An open-source maintainer has three small frustrations with Claude Code. She has to wait for a reply to finish before checking her setup, she can't remember which setting turns on vim keys, and her agent keeps retrying GitHub calls after hitting a limit.

Version 2.1.116 dealt with each. The `/doctor` command can be opened while Claude is responding, without waiting for the current turn to finish. Search in `/config` matches option values, so typing "vim" finds the Editor mode setting even though that word is not in the setting's name. The Bash tool surfaces a hint when `gh` commands hit GitHub's API rate limit, so that agents can back off instead of retrying.

All three arrive once she updates to 2.1.116 or later.